A flaky failure haunts a karaoke-venue booking system's custom log reader. On busy days, the request for the newest, still-growing block of the Access Transparency log sometimes returns `404`, and the reader concludes that data has disappeared.

That block is a partial tile of the transparency log (beta) in the Compliance API, addressed with the suffix `.p/{width}`. Hash tiles and entry bundles both have this form. A partial tile is superseded as the tree grows, and it is served with `Cache-Control: private, no-store`, so it should not be cached. After the tile fills, its earlier partial form can return `404` even though the full tile exists.

Falling back is the client's job, as the C2SP tlog-tiles specification says. On that `404`, request the same tile without the suffix, such as `GET /v1/compliance/transparency_log/tile/{level}/{index}`. Standard tlog-tiles clients already do this, so a custom reader must add the step itself.